**I set cache breakpoints in our Claude API calls months ago and haven't looked since. Is there anything to monitor, or is it fire-and-forget?**

It needs watching, and the place to watch is the usage fields in API responses. Learn what a healthy cache loop looks like there for your app. At minimum, `cache_read_input_tokens` should be nonzero. Prompt caching mostly fails by silent invalidation, so those fields are how you notice a break.

When cache reads fall, hunt down the specific invalidator. Candidates include dynamic content in the cached prefix, a model change (the cache is per model), or a mid-conversation change of top-level effort on the Messages API. Re-verify after every change, not just at setup.